**Worked example: Claude's code calls a tool that needs ten minutes**

An agent on the Claude Messages API combines two features. Async tools let it mark a slow call with `status: "running"` and report the outcome later. Programmatic tool calling lets code written by Claude call the application's tools.

The situation is as follows. An earlier direct call, `toolu_01`, started a test job and got a running result, and that job has just finished. The newest response has a `tool_use` block, `toolu_02`, for an export that takes about ten minutes, and its `caller` field names code execution. The user has also typed a question.

**Step 1: classify the new call.** The `caller` value shows that Claude's code issued `toolu_02`. A running result isn't an option for it, so the answer has to be final.

**Step 2: respect the time limit.** The code waits about 4 minutes for its result, which is too short for the export. The application replies inside that window with a final result saying that the work continues. Claude can fetch the output through a later tool call.

**Step 3: add what is allowed.** The late result for `toolu_01` can share the message.

```json
{
  "role": "user",
  "content": [
    { "type": "tool_result", "tool_use_id": "toolu_02", "content": "Export 7 started and is still in progress." },
    { "type": "tool_result", "tool_use_id": "toolu_01", "content": "Job 12: 227 passed, 1 failed: test_login" }
  ]
}
```

**Step 4: hold the question.** Claude's code run hasn't finished, so this message is limited to `tool_result` blocks. The same limit applies during an unfinished server tool or MCP connector call. The application sends the user's question once a response comes back with none of these still open.